A 403 response reading "Invalid state" means that the `state` value coming back from Zoom's authorization step did not equal the value stored in the session:

```javascript
if (state !== req.session.state) {
  return res.status(403).send('Invalid state');
}
```

Only after passing this check does the server exchange the authorization code for tokens. It POSTs `grant_type=authorization_code`, `code`, `redirect_uri` and `code_verifier` to `https://zoom.us/oauth/token`, with a Basic `Authorization` header holding the client ID and client secret joined by a colon and base64-encoded. Both steps happen in the `/auth` callback of the Zoom plugin's Hello World Zoom App.